**Reading an instant `cancel` or a missing second call from Claude**

An immediate `decline` or `cancel` from Claude doesn't have to mean that a person said no. The same holds for a `cancel` that arrives at the tool call's timeout, or a second call that never comes. Along with a call that lacks the `elicitation` capability, these are what a remote Model Context Protocol (MCP) server on specification version 2026-07-28 sees when Claude can't display its elicitation request, a form or link asking for input. Unanswered earlier requests during Claude's reply to the same message can also lead it to cancel one unseen.